"Set a goal and Claude Code keeps working until it is met" is the title of the entry in Anthropic's Claude changelog that announced the new `/goal` command. The entry listed its surface as the CLI, the command-line interface, and its department as Engineering. It described `/goal` as a command that takes a completion condition and keeps Claude looping across turns until that condition is true.